**Q: Listing the stop reasons to handle for structured outputs on Claude Fable 5.2. Include `schema_enforcement_failed`?**

Claude Fable 5.2 won't send it. The `stop_reason` on a response tells you why Claude stopped, and `schema_enforcement_failed` is a value that Claude Mythos Preview and models numbered 5.5 or lower don't return when you use structured outputs (schema-constrained JSON or strict tool use).

Its absence doesn't prove that the output matches your schema in every detail. On these models, for example, a string `enum` value can come back with different capitalization than the schema lists, and the response still finishes normally without any special `stop_reason`. Checks of that kind belong in your own code.